**Q: I read that EFS is for internal use, and we ship a Claude-based product to outside users. Are we disqualified? And what's this "promptable offering" term?**

You aren't disqualified. A company may apply for Enterprise Frontier Safeguards (EFS, in beta) even when people outside the company use something it built on Claude.

A promptable offering is a product in which those outside people prompt the model and receive open-ended responses. The label matters because, when you apply from Claude Platform, Claude Platform on AWS, or Claude Models on Google Cloud (Anthropic managed), the application covers your internal use of EFS, while coverage of the product turns on whether it is a promptable offering.